A finance manager reviewing software spending finds a long list of per-person licences, each bought to handle one small piece of a larger job. She asks how another firm got out of that pattern. Before adopting Claude Cowork, the venture firm Airtree spent a year exploring various AI and automation tools. Partner Jackie Vullinghs told Anthropic that seats and subscriptions quickly add up, especially when a tool is used for only one step in a workflow rather than end to end. Fit with existing habits mattered as well. Vullinghs said Airtree didn't want to retrofit how it works around a new tool, and that Cowork meets the team where it already is, in Google Docs, Granola and Slack.